`Data` and `MediaType` are the two properties you set on a `Base64ImageSource`, the inline image source of the Claude API C# SDK. `Data` takes the file's contents as a base64 string, which `Convert.ToBase64String(File.ReadAllBytes(...))` produces from a local path. `MediaType` states the format, and a PNG file uses `MediaType.ImagePng`. The source then becomes the `Source` of an `ImageBlockParam`.

```csharp
string imageData = Convert.ToBase64String(File.ReadAllBytes("chart.png"));

var block = new ImageBlockParam { Source = new Base64ImageSource { Data = imageData, MediaType = MediaType.ImagePng } };
```